Every few months Noor, a real estate agent, drags everything on her desktop into a folder called "sort later," and within weeks the clutter is back. She has now had Claude organize the desktop through a Claude Desktop task, and she doesn't want to end up in the same spot again.

One cleanup helps, but a system is what keeps things tidy going forward. In the same conversation, Noor can ask Claude to set up folder conventions that she can maintain herself. A follow-up prompt for this reads: "Set up a Downloads folder too, and show me a simple system for where new files should go so this doesn't pile up again." That request covers both a home for incoming downloads and plain rules for placing each new file.